**Comparison: retrying and discarding ideas, before LLMs and now**

Anthropic's Office Hours interview between Boris Cherny, creator of Claude Code, and Andy Fang, co-founder and CTO of DoorDash, contrasted older engineering habits with those that the two men consider suited to fast-changing large language models (LLMs).

| Situation | Older view | View expressed in the interview |
|---|---|---|
| An idea failed | Cherny said that before LLMs, trying the same idea over and over was dysfunctional, because a person should be learning instead. | Cherny said that the exact same idea, tried again a couple of months later with a newer model, sometimes just works. |
| Something already works | Fang said that engineers feel a strong affinity for a working thing they have built. | Fang said that DoorDash has tried to teach its teams that it is okay to throw an idea away. |

Cherny made his remark in response to a story from Fang. Fang's first attempt to ship a production feature with Claude Code, made under a self-imposed rule of asking no one for help, fell short: he could not get the agent to configure his local environment correctly. He ran the same attempt again, probably at the beginning of 2026, and it "just worked." He went on to ship to production in five different languages.

Fang's reason for the second row was the pace of change. Because model capabilities move so quickly, he said, an engineer has to reimagine how things are built, whether the thing in question is a personal setup or an agent under development.